**Letting an srt-sandboxed process use a Unix socket**

Opening a single socket such as `/var/run/docker.sock` to a process in the Anthropic Sandbox Runtime (srt) is possible on macOS but not on Linux. Both platforms block Unix sockets by default, yet Linux does it with seccomp filters (x64/arm64 only), which cannot filter by path. If seccomp is unavailable, Linux leaves sockets unrestricted and shows a warning. The per-path allowlist is `allowUnixSockets`, honoured on macOS and ignored on Linux. Setting `allowAllUnixSockets: true` permits every socket on macOS and turns off the seccomp blocking on Linux.